`tools` and `maxIdleMs` go in the options object of the Claude Managed Agents (beta) session tool runner, the TypeScript helper that executes allowed custom tool calls. The session ID is the first argument and the options come second. `tools` holds `betaZodTool` definitions, each named as on the agent: below, `runTests` is such a definition with the name `run_tests`. A `maxIdleMs` of `0` means no idle timeout.

```typescript
const runner = client.beta.sessions.events.toolRunner(session.id, { tools: [runTests], maxIdleMs: 0 });
```